The Windsor.ai Ads and Marketing Data plugin does more than read data, according to its Claude marketplace listing. After naming the sources that users can analyze in Claude, Cowork and Claude Code, the listing adds that users can "make changes on many of them." The word "many" limits the claim: making changes is offered on many of Windsor.ai's 350+ sources, not on all of them.